**Worked example: one call to `createMeetingCommand`**

The partner-built Zoom plugin in anthropics/knowledge-work-plugins illustrates meeting creation with a TypeScript function, `createMeetingCommand`. Suppose a scheduling service calls it to book a team planning session.

The caller supplies an `idempotencyKey`, because the architecture requires a caller-provided key on every create request. The input also carries `hostUserId`, an explicit user for S2S (server-to-server), along with `topic`, `startTime` and `duration`.

Two checks run before Zoom is contacted:

```ts
const cached = await deps.idempotency.get(input.idempotencyKey);
if (cached) return cached;

if (!deps.breaker.canCall()) {
  await deps.queue.publish('meeting.create.delayed', input);
  return { accepted: true, mode: 'degraded_queued' };
}
```

A cached result is returned as it stands. If the circuit breaker around the Zoom API refuses the call, the function enters degraded mode and queues the command for delayed processing.

With both checks passed, the function gets a bearer token from the token broker, which the architecture describes as a central service with a distributed lock (Redis or a Postgres advisory lock). It then sends `POST https://api.zoom.us/v2/users/{hostUserId}/meetings` with this body:

```ts
JSON.stringify({
  topic: input.topic,
  type: 2,
  start_time: input.startTime,
  duration: input.duration,
})
```

Assume Zoom answers 503 and then succeeds. The request is wrapped in a retry configured as `{ retries: 4, baseMs: 300, maxMs: 5000 }`, limited to statuses 429, 500, 502, 503 and 504, so the 503 is tried again. After the success the function records it on the breaker, stores the result under the idempotency key for 3600 seconds, and publishes `meeting.created`. Had the operation failed in the end, it would have recorded a breaker failure and rethrown the error.